Start by asking whether your platform and model are supported and whether you need an execution environment of your own. With support in place and no such need, let Anthropic run the scripts through which Claude calls your tools: that is Anthropic-managed execution of programmatic tool calling. If that offering doesn't meet your requirements, a second decision follows. Security as a critical concern points to self-managed sandboxed execution. An application that can safely run arbitrary code, built by a team that wants the smallest implementation, points to client-side direct execution.